The agent behind a weather-data charting tool reported a hostname starting with `cma-sandbox-`, and its developer wants to see that container in Docker. By the time she looks, several minutes later, nothing shows up.

On the self-hosted Claude Managed Agents Compose stack (for development), this command lists the sandbox containers, where agent tools run:

```bash
docker ps --filter label=cma-server.sandbox
```

An empty list is normal after a pause. A sandbox container exits about a minute after a turn ends, and the session's next message starts a new container. To catch one, she leaves the chat open in her `ant` terminal, asks the agent to run `hostname` again, and repeats the `docker ps` command in her first terminal while the reply is arriving. The list then includes the container that the agent names.